Arjun's parser for customer records assumes that every entry in the enrollment part of the JSON is an object with one status. He wants to check that assumption before shipping.

The example response of Get User Profile, the beta Claude API endpoint that retrieves a user profile by ID, shows that it fails. Its `programs` object looks like this:

```json
"programs": {
  "cyber": {
    "requirements": null,
    "status": "active",
    "tiers": {
      "a": {
        "status": "inactive"
      },
      "b": {
        "status": "inactive"
      },
      "c": {
        "status": "inactive"
      }
    }
  },
  "efs": null
}
```

The `cyber` entry has `requirements`, its own `status`, and `tiers`. Tiers `a`, `b` and `c` each report a separate `status`, here `"inactive"` while `cyber` itself is `"active"`. The `efs` entry is null. Arjun adds a null check per entry and reads tier statuses apart from the program status.